**Short row counts in `vN/results.jsonl`**

`vN/results.jsonl` records the outcome of each case and repetition in a `/claude-api hillclimb` eval of a Claude-powered app. When it contains fewer rows than the expected N×R (cases times repetitions), the remedy is to launch the runner again with exactly the same command. Resume is idempotent for each (case, rep) pair, meaning one repetition of one case, so the runner picks up from the point where it stopped.